Coordinate scaling is the step that converts the click positions returned by Claude's Computer Use API into positions on the real screen. Anthropic's May 13, 2026 guide "Best practices for computer and browser use with Claude", written for the Claude 4.6 family and Claude Opus 4.7, calls for it whenever a screenshot is resized before being sent:

```python
# Your screen is screen_w x screen_h
# You sent a screenshot resized to display_w x display_h
scale_x = screen_w / display_w
scale_y = screen_h / display_h

screen_x = int(api_returned_x * scale_x)
screen_y = int(api_returned_y * scale_y)
```

The guide warns that skipping this step offsets every click consistently. The same happens when `display_width_px` / `display_height_px` differ from the dimensions of the image actually sent.